`create-settings-command.md` is an example slash command, titled "Create Plugin Settings", in the plugin-settings skill of the plugin-dev toolkit for Claude Code. It is kept in Anthropic's claude-plugins-official GitHub repository, at `plugins/plugin-dev/skills/plugin-settings/examples/create-settings-command.md`. The command helps users create a settings file at `.claude/my-plugin.local.md` from the preferences they give. In that path, `my-plugin` is a placeholder: it stands for the plugin's name in the example.